A ski resort's trail-report writer has a saved agent whose model requests are pinned to US inference. A colleague's pull request starts some runs with `"model": {"id": "claude-sonnet-5-6"}` and nothing else, and the reviewer asks whether those runs stay pinned.

They don't. Claude Managed Agents (beta) stores the inference geo pin, the geography that serves model requests, in the `model` object. A session created with `agent_with_overrides` replaces that object entirely, so a `model` override without `inference_geo` clears the agent's pin. The session then follows the workspace's `default_inference_geo`.

To keep the geography fixed, include the field in the override. In Python, the `agent` argument becomes:

```python
agent_config = {
    "type": "agent_with_overrides",
    "id": agent.id,
    "model": {"id": "claude-sonnet-5-6", "inference_geo": "us"},
}
```

The overridden value is validated against the workspace's `allowed_inference_geos` when the session is created.